**I'm mocking the Claude API for tests. When deleting an organization webhook endpoint succeeds, is it an empty 204 or is there a body?**

There is a body, and the status is 200. A successful call to the beta Delete Organization Webhook Endpoint method, `DELETE /v1/organizations/webhooks/{webhook_endpoint_id}`, returns JSON in this shape:

```json
{
  "id": "id",
  "type": "webhook_endpoint_deleted",
  "webhook_endpoint_id": "webhook_endpoint_id"
}
```

The values shown for `id` and `webhook_endpoint_id` are placeholders. In a realistic mock, give both the ID of the deleted endpoint, since the deprecated `id` always matches `webhook_endpoint_id`. Keep `type` fixed at `webhook_endpoint_deleted`. Your mock can also return `404` when the `anthropic-beta: webhooks-2026-10-07` header is absent, as the real API does.